**Which certificates do I actually have to generate myself for a Claude Enterprise MCP tunnel? A colleague told me it's all of them or none.**

Your colleague is leaving out the middle path. When you use your own certificates with an MCP tunnel in Claude Enterprise, the piece you always create is the certificate authority (CA). The server certificate, which belongs to the proxy in the tunnel stack, is optional. You can create only the CA and let the stack's setup component issue and renew the proxy's server certificate, or you can create both. The "none" case is a separate option, the setup token, where the setup component produces the CA as well as the server certificate.